**Glossary: outcome evaluation terms in Claude Managed Agents**

Claude Managed Agents is a beta API. Its SDK adds the `managed-agents-2026-04-01` header to `client.beta.sessions.*` calls automatically, and outcomes need no further header.

**Outcome.** A task plus a rubric, sent to a session as a `user.define_outcome` event. The harness iterates, grades and revises until the rubric is met, `max_iterations` is hit, or the work is interrupted.

**Grader.** The scorer of each iteration, working in a context window independent of the agent's.

**Evaluation events.** The three event types that report grading: `span.outcome_evaluation_start`, `span.outcome_evaluation_ongoing` and `span.outcome_evaluation_end`. They travel on the session's ordinary event stream, mixed in with `agent.*` and `session.*` events, so `sessions.events.stream` or `sessions.events.list` is all a client needs to read them.

**`iteration`.** A zero-based counter. The start event carries it when the grader begins scoring an iteration, and the end event carries it when the grader finishes. A value of `0` denotes the first grading pass, and `2` denotes the third.

**Heartbeat.** A `span.outcome_evaluation_ongoing` event, emitted while the grader runs. It tells the client that scoring is under way. The grader's reasoning stays opaque, so a heartbeat reveals nothing of what the grader is thinking.

**`outcome_id`.** The server-assigned identifier of an outcome, shaped like `outc_01a...`. Start events, heartbeats and end events all include it, which makes it the field for sorting evaluation events by outcome.

**`outcome_evaluation_start_id`.** A field of the end event. Ordinarily it holds an event ID shaped like `sevt_01def...`. When a `user.interrupt` arrived before evaluation had started, it is an empty string instead, and a client has to check for that before looking anything up with it.